Amara looks after a mixed fleet of Linux, macOS, and Windows laptops. She has working model settings for Claude Desktop on third-party (3P) and plans to paste the same text everywhere:

```json
{
  "inferenceModels": [
    { "name": "claude-sonnet-5", "maxEffort": "high" },
    { "name": "claude-opus-5", "maxEffort": "high" }
  ],
  "defaultModelEffort": "medium",
  "alwaysStartWithDefaultModel": true
}
```

The right form depends on how each device receives its configuration. Plain JSON like this is the form that the Linux managed file uses, and it is also the form of a bootstrap server response. A macOS profile and the Windows registry need the same values encoded for them, following the "Value types" rules in the Claude Desktop on 3P documentation. Amara can use the JSON as written for her Linux machines, and she should encode the three keys by those rules for her macOS profile and her registry entries.